**Attaching a user's identity to Claude Desktop on 3P activity**

One switch makes Claude Desktop on 3P show who is signed in, place that identity in Claude's system prompt, and report it to the organization's OpenTelemetry collector under the `enduser.id` attribute, unless a static `enduser.id` in `otlpResourceAttributes` overrides it there. Sign-in provides the identity; if it provides nothing, the app falls back to the OS login name. The switch is the boolean key `endUserAttribution`, supported from version 1.25927.0.